Chat and Cowork unified, the experience that puts Cowork's features in claude.ai chat, appears under several identifiers in the Claude Enterprise Analytics API. Most of its activity carries the product value `chat_cowork_unified` instead of `chat` or `cowork`. User activity and skill, connector, and plugin usage report it in the `chat_cowork_unified_metrics` object. Activity summaries count it in three fields:

```
chat_cowork_unified_daily_active_user_count
chat_cowork_unified_weekly_active_user_count
chat_cowork_unified_monthly_active_user_count
```